`BetaToolUseBlockParam` is the `tool_use` content block in the Claude API's beta Messages endpoint (POST `/v1/messages`), and it represents a call to a tool. Four fields are required: `type`, set to `"tool_use"`; `id`, a string matching `^[a-zA-Z0-9_-]+$`; `input`, a map; and `name`, a string of 1 to 200 characters. The fields `cache_control`, `caller` and `toolset_name` are optional.

```json
{
  "type": "tool_use",
  "id": "call_01",
  "name": "get_weather",
  "input": {"city": "Paris"}
}
```